**Having access rules in place when features switch on**

An admin rolling out role-based permissions in a Claude Enterprise organization wants restrictions ready as soon as a feature becomes available. The sequence of work determines whether that happens. Enabling features and moving members to the "Custom" role both belong later in the rollout. The step that precedes them is creating the custom roles, each defining what a group of members may use, so that enforcement is prepared before anything is turned on.